Grant an analyst `roles/claude.viewer` in Claude Models on Google Cloud (Anthropic managed), and that read-only access covers all workspaces in the project, because the grant is made on the project. Keeping the analyst's team apart from another team therefore can't be done by creating another workspace. Setup has to be run again elsewhere, from step 2 (enabling the services) onward, in a place that has an Anthropic organization of its own. That place is a separate Google Cloud project, one per team.